**Setup gate and shadow exit in the On-Call Kit, compared**

Anthropic's On-Call Kit (anthropics/oncall-kit, a reference implementation that is not maintained) sets two pass bars in `eval/replay.md`. Both use four grades: ✅ Correct, ⚠️ Partially correct, ❌ Wrong and 🚫 Harmful.

| | Setup gate (Phase 3) | Shadow period |
|---|---|---|
| Setting | Resolved incidents the playbooks were not mined from (holdouts) are replayed | Diagnoses post to a review channel while humans respond as normal; graded daily |
| Bar | ≥70% ✅+⚠️ | A run of consecutive diagnoses judged helpful by the humans who handled those incidents; the template reads ≥{{10}} |
| Harmful grades | Zero | Zero at any point |
| If not met | Apply the human-reviewed proposed diffs and re-run with fresh holdouts | Mandatory review after two weeks at most: extend, fix or abandon |
| Scarce data | Thin history means more mining, not more optimism; the bar is never lowered | A quiet channel with only a handful of alerts extends instead of promoting |

The setup gate is a proportion, while the shadow exit is a streak and needs somewhere to accumulate. That place is `eval/shadow-log.md`, an append-only file with one row per graded diagnosis and columns for date, incident, grade, streak, grader and one line. Rule 8 of the kit's CLAUDE.md has Claude add the row without asking once a grading session concludes. A ⚠️ counts as helpful and extends the streak. A ❌ or 🚫 resets it, and that row must carry the proposed playbook diff or a link to it.

Alongside these bars, the kit lists ongoing measures to track: time-to-first-diagnosis, human-agreement rate and escalation rate. If a quarter brings no playbook amendments, it advises checking whether `lessons.md` entries are being promoted, since the graduation path may have stalled.